Tomás maintains an open-source mapping library and is considering an automated reviewer. His worry is that it will only hunt for bugs and miss the project's written rules or what reviewers said in the past.

The Code Review plugin in the Claude marketplace on claude.com covers more than bugs. It assigns five independent reviewer agents to a pull request, and each examines the changes from a different angle:

1. CLAUDE.md compliance checking
2. Bug detection
3. Git history context analysis
4. Review of previous PR comments
5. Code comment verification

The five work in parallel. For Tomás, this means one agent checks the changes for compliance with CLAUDE.md, another draws context from the git history, and another looks at earlier pull request comments. Running `/code-review` on a PR branch launches the full review.